**Q: For CAM scripting through the Fusion connector, my understanding is that I should leave Fusion in the Design workspace and let the script switch to Manufacture. Have I got that right?**

Yes. According to the Claude for Manufacturing plugin's CAD adapter reference, the connector's wrapper crashes when the active product is CAM. Every call should therefore be made with the Design workspace active, and the switch to Manufacture should happen inside the script. If the crash does occur, workspace sync is lost until a person clicks a workspace tab in Fusion, so the reference says to ask the user to click one.